**Q: To force JSON, I send a final assistant message containing only `{`. Claude Haiku 5.5 rejects the call. Did I format something wrong?**

The formatting isn't the issue; the technique is. Ending a request with a partial assistant message for the model to continue is called assistant message prefill, and it returns an error on Claude Haiku 5.5. This is one of the breaking changes from Claude Haiku 4.5. The rule on Claude Haiku 5.5 is that the last entry in `messages` must be a user turn. Delete the trailing assistant entry with the opening brace so that the conversation finishes on the user's message. Check any helper code that appends such an entry automatically, because it will trigger the same error.